**Azure-hosted Foundry, threshold compaction: how many Claude models, and which?**

Seven. On Microsoft Foundry (hosted on Azure), threshold compaction is in beta through the Messages API for these models:

1. Claude Opus 5.5
2. Claude Opus 5
3. Claude Opus 4.8
4. Claude Sonnet 5.6
5. Claude Sonnet 5.5
6. Claude Sonnet 5
7. Claude Haiku 5.5

With one of those models, the API can summarize older conversation context inside an ordinary request once input tokens reach your threshold. You opt in with a `compact_20260112` edit in `context_management.edits` and send the beta header `compact-2026-01-12`. The trigger defaults to 150,000 input tokens and must be at least 50,000.